`/claude-api latency-optimize` works on a copy when it searches for speedups with the user away. The claude-api skill's latency workflow places that copy of the Claude API project in a temporary directory the session can already write to, and makes and times each change there. It does not use a new branch for this. The application's own files stay as they were, and every change comes back as a patch file, with the timing code delivered the same way.